**Q: I look after our ERP, and I'm checking my understanding before anything runs overnight. The Claude for Manufacturing production report skill can't change records in our systems, correct?**

Correct. The `daily-production-report` skill in Claude for Manufacturing is read-only. It reads, computes, prices and proposes, and it writes nothing to any system of record. When an ERP is connected (Oracle NetSuite or Infor M3), the skill reads standard cost and open work orders from it. The skill gives this read-only design as precisely the reason that Chain 3, the plugin's overnight run of the morning report, is safe to run unattended. What it does save is the report page itself, as a file.